**Reading three log lines from a Claude Sonnet 5.5 service**

A team logs `input_transformations` for each Claude API response. They get that array by sending the beta header `thinking-binding-controls-2026-08-01` while leaving `prefix_mismatch_behavior` unset, which changes nothing about what the model receives. Their aim is to catch thinking blocks that failed the prefix check (the comparison of `system`, `tools`, and earlier messages against what each block's signature recorded) and still reached the model. Claude Sonnet 5.5 can answer such a request with either a 400 error or no error.

**Line 1: status 200 with this body fragment.**

```json
{
  "input_transformations": [
    {
      "type": "thinking_mismatch_allowed",
      "path": "messages.1.content.0",
      "reason": "prefix_binding_mismatch"
    }
  ]
}
```

One block failed and was passed through. The `path` locates it in the request. Had three blocks failed, three entries would appear, one per block. The team is billed for these blocks, and the model worked from reasoning about content that has since changed.

**Line 2: status 400, message containing `bound to a different conversation`.** A block failed the check, and this time the API rejected the request.

**Line 3: status 200, array empty.** No block failed. In ordinary traffic that is the healthy result. If the request was a deliberate attempt to trigger a failure, it proves nothing, and the team should confirm that the conversation contains a thinking block from Claude Sonnet 5.5.

Neither line 1 nor line 2 forecasts the next request. With the setting unset, the service needs both an error handler for the 400 and an alert on `thinking_mismatch_allowed` entries.